**Spelling out what success looks like for a PDF extraction Skill**

Saving extracted text to output.txt in a clear, readable format is one statement a grader could check after Claude uses an Agent Skill on a PDF. A data-driven evaluation stores such rubric statements next to the Skill name, request and input file, shown here with one statement:

```json
{
  "skills": ["pdf-processing"],
  "query": "Extract all text from this PDF file and save it to output.txt",
  "files": ["test-files/document.pdf"],
  "expected_behavior": [
    "Saves the extracted text to a file named output.txt in a clear, readable format"
  ]
}
```

The rubric's field is `expected_behavior`. Running the evaluation is currently left to a system the developer builds, as nothing built-in does it.